**Questions and Answers: What "Claude Code for Semiconductor Teams" Covers**

*What kind of event is it?*
It is an Anthropic webinar, offered on demand, whose full title is "Claude Code for Semiconductor Teams: Live AMA with Anthropic's Applied AI Team." The format is an open ask-me-anything (AMA) session with Eric Burns, Mahima Rupakula and Jeff Garcia of Anthropic.

*Is it limited to success stories?*
No. Anthropic frames the AMA around what is not working as well as what is, and it also invites questions on where Claude's capabilities are heading.

*What does it say about hardware design work?*
One listed topic is what "project-level task execution" looks like in practice for hardware design workflows. Anthropic contrasts this with line-level autocomplete and calls it a step change beyond that, and the webinar sets out to explain why.

*Does it address fitting Claude Code into a team's current setup?*
Yes. The webinar covers how to integrate Claude Code into an existing engineering environment, and the method it names is MCP (Model Context Protocol) servers.

*Is there anything on current capabilities and future plans?*
The last listed topic has two parts: where Claude's capabilities are for semiconductor use cases, and what is on the roadmap.